TAMKO's team tackled the frequent restarts on its Columbus, Kansas, polyester mat line by handing AI material that no one had time to read together: years of process data, engineering drawings, equipment models and operating manuals. Many manuals were in Italian, since an Italian company built the plant. The team also changed its question, asking for the best settings for the whole line and what it was missing, where before it had fixed one problem at a time. As CEO David Humphreys recounted to Anthropic, employees then optimized production settings, installed new equipment and added automated controls.